**Q: How are the permissions for user roles split up among Zoom's classic OAuth scopes?**

The Role category has three scopes, each a permission that an app can request:

| Scope | Description |
|---|---|
| `role:master` | View and manage sub account user roles |
| `role:read:admin` | View all user roles |
| `role:write:admin` | View and manage all user roles |

One scope views only, and two both view and manage. The two managing scopes differ in whose roles they describe: `role:master` names sub account user roles, and `role:write:admin` names all user roles. These three entries make up the whole Role category in the classic scopes reference of the Zoom plugin for Claude (`oauth` skill, anthropics/knowledge-work-plugins).